When the Zoom REST API answers with `429` or any `5xx` status, a system creating meetings at volume needs a planned response. The approach given by the Zoom plugin, a partner-built Claude plugin in the anthropics/knowledge-work-plugins repository, is to retry with jitter (randomized spacing between attempts) and then place the request on a queue for delayed retry. This is the first concrete fallback listed in its High-Volume Meeting Platform pattern.